**Q: My teammate uses bash and I use PowerShell. How does each of us lay out the folder and variables for the Claude MCP tunnels quickstart?**

You both create an `mcp-tunnel` directory containing `config` and `data`, move into it, and set `TUNNEL_DOMAIN` and `TUNNEL_TOKEN` to the values from the tunnel's **Connection** section in the Claude Console. MCP tunnels are in research preview on Claude Platform.

On macOS or Linux:

```bash
mkdir -p mcp-tunnel/{config,data}
cd mcp-tunnel
export TUNNEL_DOMAIN=YOUR_TUNNEL_DOMAIN_HERE
export TUNNEL_TOKEN='eyJ...'
```

In Windows PowerShell, the variables take the `$env:` prefix:

```powershell
New-Item -ItemType Directory -Force -Path mcp-tunnel/config, mcp-tunnel/data | Out-Null
Set-Location mcp-tunnel
$env:TUNNEL_DOMAIN = "YOUR_TUNNEL_DOMAIN_HERE"
$env:TUNNEL_TOKEN  = "eyJ..."
```

Replace both placeholders with your real domain and token.